**Transcripts from our Claude Code self-hosted runner are missing file diffs for some Bash commands. I thought every one was recorded. How do I get them back?**

Set `bashEditDiffEnabled` to true in managed settings, and you get every diff.

The gaps trace to Claude Code 2.1.330, released November 20, 2026. That version changed Bash commands on the self-hosted runner to skip the file diff when nothing needs it, which means a transcript can lack the diff. If you read transcripts to see what a Bash command changed, turn the setting on. The place for it is managed settings.